**Lookup Notes for an Engineer Deploying Claude for Legal**

Anthropic's Claude for Legal content can be installed as a Claude Cowork or Claude Code plugin, or deployed through the Claude Managed Agents API behind a team's own workflow engine. These notes match common requests to locations in anthropics/claude-for-legal.

**Request: run a scheduled agent as a Managed Agent.** Open `managed-agent-cookbooks/`. Each scheduled agent has a directory of its own, and there are five:
- `renewal-watcher`
- `reg-monitor`
- `launch-radar`
- `docket-watcher`
- `diligence-grid`

This is where to find `agent.yaml`, leaf-worker subagents, examples of steering events and security notes for each agent.

**Request: find the repository's tooling.** The `scripts/` directory contains two shell scripts, `deploy-managed-agent.sh` and `test-cookbooks.sh`, and three Python files, `validate.py`, `orchestrate.py` and `lint-tool-scope.py`.

**Request: identify the plugin for a legal team's subject.** Renewals, escalations and in-house review of vendor, NDA and SaaS agreements belong to `commercial-legal`. A deal team asking about M&A diligence, closing checklists, board consents or entity compliance needs `corporate-legal`. Questions on worker classification, leave, investigations or hire and termination review go to `employment-legal`. The `privacy-legal` plugin handles data processing agreements (DPAs), data subject access requests (DSARs), privacy impact assessments (PIAs), privacy triage and policy monitoring.

Whichever route is chosen, the system prompt and skills are the same, and every output is a draft that a lawyer reviews, verifies and takes professional responsibility for.